The Discord plugin is one of Anthropic's channel plugins in the `claude-plugins-official` repository, alongside fakechat, iMessage and Telegram. It connects a Discord bot to Claude Code by way of an MCP server. Whenever the bot receives a message, that server forwards it to Claude. The same server also supplies tools with which Claude can reply, react to messages and edit messages on Discord.